**Q: A colleague told me I should be able to triage the Enterprise Search digest just by reading it, without opening each thread or doc first. True?**

Your colleague has it right, at least as the design goal. The digest skill in Anthropic's Enterprise Search plugin directs Claude to include enough context in each item that you can decide whether to dig deeper without clicking through to the original message or document. The skill's sample entries show the level of detail:

```
- ~~email: Finance team requesting Q2 projections by Friday
- ~~chat: Todd shared template in #finance (Monday)
```

Here `~~email` and `~~chat` are placeholders for your connected tools. Each sample line says who did what, and includes a deadline or a day.